The both-wrong case in the Step 2 bakeoff of Run 1 of the Claude Code Migration Kit was the one difference, out of 14, where neither translator got the toml 0.10.2 behavior right. The translator that followed the rulebook silently emitted corrupted output, `"01xundefined"`, where Python crashes. That output was fully legal under the rules as they stood before amendment. According to the run notes, this bug class would have replicated across the whole fan-out.